**Q: A plugin's marketplace wants to run a command during install. I'd like to review it first and then approve that exact command, not blanket-accept with `-y`. Possible?**

Yes, with Claude Code v2.1.271 or later. When a `claude plugin install --json` run displays a marketplace-declared command without running it, the `failed` result includes a `shownCommand` object. That object contains the command as it was displayed, the plugin it belongs to, and the command's `sha256` hash.

After reviewing the command, re-run the install and pass that hash:

```bash
claude plugin install formatter@my-marketplace --accept-command <sha256>
```

Do this from your own terminal. Inside a Claude Code session the flag has no effect. It also can't be combined with `-y`.